An Amazon S3 bucket belonging to your organization is what switches Enterprise Frontier Safeguards (EFS) on for real on Amazon Bedrock, where EFS is a beta. The feature becomes live when that bucket is connected. Bedrock may report EFS as `enabled` earlier than that, and the report doesn't change the outcome: until the connection exists, Bedrock keeps copies of your prompts and responses in storage managed by AWS, and that arrangement is not EFS.